A tunnel client, for an MCP tunnel in Claude Enterprise, is each pod or host that runs the tunnel stack. A tunnel accepts 4 of them at a time, yet you should run three at most, counted across all clusters and hosts, since a change can add one more. Crossing the limit of 4 doesn't always show immediately: a client may connect successfully at first and then be refused when it reconnects later.